Impact and feasibility together set the order of recommendations, each of which says what to build, change or investigate further and points back to particular findings. Potential impact sets the order of opportunity areas, which identify unmet or underserved needs, shortfalls in current solutions and new capabilities that would unlock value. Both rules come from synthesize-research, a skill in the product-management plugin of Anthropic's GitHub repository anthropics/knowledge-work-plugins.